**Resumable Messages: precedence and beta terms**

Resumable Messages brings its own rules for handling a stop on the Claude API. On a request that enables it, those rules replace the steps that other features give for the same stop. The feature is in beta (header `resumption-2026-10-08`). It is provided under the customer's agreement with Anthropic, such as the Commercial Terms of Service, and under the Beta Services section of the Service Specific Terms.